The trip activity, `inference_hooks_circuit_breaker_tripped`, is written to the Activity Feed once for each trip of the Inference hooks circuit breaker. A trip occurs when sustained webhook failures from a Claude Enterprise organization's AI security server cause Anthropic to stop enforcement. For as long as the breaker remains tripped, the feed receives no per-request Inference hooks activities. That single entry is therefore all the feed holds about the tripped window.